**Does the gateway container in MCP Tunnels' compose file get write access to my certs and config? I figured it must, since setup writes to the same folder.**

It doesn't. In the reference `docker-compose.yaml` for MCP Tunnels (private beta), the `mcp-gateway` service mounts both of its volumes read-only:

```yaml
mcp-gateway:
  image: us-docker.pkg.dev/anthropic-public-registry/images/mcp-gateway@sha256:62ddf0897778c80997ca789189a8a0bd63df241659d661ff9d5b0e06b5ee1dcd
  volumes:
    - ./config/mcp-gateway.yaml:/etc/mcp-gateway/config.yaml:ro
    - ./tunnel-data:/data:ro
```

The first mount places your gateway config at `/etc/mcp-gateway/config.yaml`. The second exposes `./tunnel-data` at `/data`. The one-time `setup` service uses the same image but mounts `./tunnel-data` without `:ro`, since it writes the tunnel token and certificates there. The excerpt shows only the image and volumes.